# Seeing `'auto'` or `'bypassPermissions'` in a settings preview

A preview of Claude Code settings may report `'bypassPermissions'` or `'auto'` as the default permission mode even though a running session would not use it. Live sessions disregard these values when project or local settings are their origin. The TypeScript Agent SDK's alpha `resolveSettings()` function applies no such filtering, because it reports `permissions.defaultMode` unmodified from each tier.

```typescript
import { resolveSettings } from "@anthropic-ai/claude-agent-sdk";

const { effective, provenance } = await resolveSettings({ cwd: "/path/to/project" });
console.log(effective.permissions?.defaultMode, provenance.permissions?.source);
```